**Authorization Server Discovery in MCP**

Authorization Server Discovery in the Model Context Protocol (MCP), specification version 2026-07-28, has two parts. The MCP server advertises its associated authorization servers, which issue access tokens, through OAuth 2.0 Protected Resource Metadata (RFC 9728). The MCP client determines an authorization server's endpoints and supported capabilities through authorization server metadata discovery. Implementations MUST follow the normative discovery requirements that the specification defines.